`agent_with_overrides` is the session-create form of `agent` in Managed Agents (beta) that starts from a saved agent and replaces chosen fields for one session. Besides `type` and the agent's `id`, it accepts an optional `version` and any of `model`, `system`, `tools`, `mcp_servers` and `skills`. List only the fields that should change. They take effect for that session alone.

```python
# value of `agent` for client.beta.sessions.create (Python)
agent = {
    "type": "agent_with_overrides",
    "id": "agent_abc123",
    "system": "Reply in French.",
}
```